Over a growing season, an irrigation planner chats with a vineyard manager on `claude-opus-5-5` and gets summarized several times. One reply with careful reasoning about a dry block of vines has been carried past two summaries. A fallback path sent the first of them to a model without preserved thinking; the second ran on `claude-opus-5-5`.

That reasoning is no longer valid. With compaction on the Claude API (beta, header `compact-2026-09-04`), a thinking block in a kept turn, meaning a turn that follows the compaction block, holds only if every compaction request since the thinking was produced ran on a model with preserved thinking. A correct latest request doesn't repair an earlier one. Compactions made before the thinking existed don't count against it.

One way to meet the condition is to send every compaction request to the conversation's own model, `claude-opus-5-5`, including on the fallback path.